**Q: I've traded rates for years and have seen spreads quoted both ways round. I take it the LSEG plugin's swap curve command computes government yield minus swap rate?**

It goes the other way. The `/analyze-swap-curve` command in the LSEG Financial Analytics Plugin defines the spread at each tenor as follows:

```
swap spread = swap rate minus government yield
```

A swap rate above the government yield therefore gives a positive spread. The government yields come from the `interest_rate_curve` tool, which the command calls in two stages, first list and then calculate, for the same currency as the swap curve. This government overlay is the fourth step of the workflow, and the swap rates it uses are those priced earlier with `ir_swap`.